`/plugins` and `/marketplace` are working commands in a Claude Code session, even though they look like misspellings. Each one opens the same interactive panel that `/plugin` opens. They are typed at the Claude Code prompt of a running session, so start one with `claude` before using them.